**Why does Claude Sonnet 5.5 reject `disabled`? It's listed as a model that can run with thinking off.**

It can, but under another type name. Claude Sonnet 5.5 takes `"between_tools"` in place of `"disabled"`, so `{"type": "disabled"}` produces a 400 `invalid_request_error` from the Claude API whose message starts:

```text
To turn thinking off on this model, send "thinking": {"type": "between_tools"} instead of {"type": "disabled"}.
```

Change the type and keep effort at `high` or lower:

```json
{
  "thinking": {"type": "between_tools"},
  "output_config": {"effort": "high"}
}
```

With that setting, Claude Sonnet 5.5 doesn't think before responding, and the short updates that it writes between tool calls come back as `thinking` blocks.